A staff engineer has inherited several poorly explained projects and a backlog of tangled tickets. Before proposing a terminal-based AI helper to her team, she wants to know which jobs another company gave it.

Anthropic's customer story lists three ways that CRED, an Indian fintech company, used Claude Code, Anthropic's command line tool for delegating coding tasks:

- **End-to-end development lifecycle:** developers relied on it from identifying incremental solutions to writing, testing and committing code, in both new and existing projects.
- **Complex task breakdown:** it broke complex problems into manageable steps while keeping structured context through features like Claude.md.
- **Repository documentation:** it generated clear, structured documentation for existing codebases, making them easier to understand and maintain across teams.

Her tangled tickets match the second use, and her poorly explained projects match the third.